CLAUDE.md files are markdown files, written by you in plain text, that give Claude persistent instructions in Claude Code. They contain instructions and rules such as coding standards, workflows and project architecture. A file's scope can be one project, one user, or a whole organization. Claude reads CLAUDE.md files at the start of every session, which makes them the tool to use when you want to guide Claude's behavior.